**In-app sign-in to a cloud provider in Claude Code**

In-app sign-in is a way for Claude Code, when managed from the Enterprise Admin Console, to sign developers in to the organization's cloud provider. It comes in three kinds: Google sign-in, Workforce Identity sign-in, and Entra ID sign-in. For Workforce Identity and Entra ID on the `broker` flow, Claude Code in the terminal can't use the OS identity broker, so the admin needs to allow browser sign-in, which works with Claude Code 2.1.345 and later.